**Querying payments and orders from Claude**

For a merchant who asks Claude about payments, three tool names apply: `fetch_payment`, `fetch_all_payments` and `fetch_payment_card_details`. Orders have a group of the same size, made up of `fetch_order`, `fetch_all_orders` and `fetch_order_payments`. All six belong to the Razorpay plugin, which the Claude marketplace lists as a way to access Razorpay merchant data directly from Claude.